**We work with a partner company that has its own Anthropic organization. Can I enable our federation rule for one of their workspaces?**

That isn't possible with the Claude API's Add Federation Rule Workspace endpoint (`POST /v1/organizations/federation_rules/{federation_rule_id}/workspaces`). It requires that both sides of the link belong to your own organization: the workload identity federation rule named by `federation_rule_id` in the path, and the workspace named by `workspace_id` in the body. Your rule paired with the partner's workspace fails that condition, and so does the reverse pairing of their rule with your workspace. The endpoint is for connecting a rule and a workspace that are both inside the organization making the call.